**Measuring how a pipeline converts and what it is worth**

For an owner who wants to see how the sales pipeline converts, dividing deals won by deals resolved gives a win rate. Multiplying each deal's value by its stage probability and summing the results gives a weighted pipeline. HubSpot supplies the data for both calculations. These definitions appear in the sample cross-source pipeline spec provided with the report-builder skill, which belongs to Anthropic's Small Business plugin.